Manual setup puts the credentials for an MCP tunnel on Claude Platform (research preview) in your hands. The tunnel stack, meaning cloudflared and Anthropic's proxy running in your network in front of your Model Context Protocol (MCP) servers, receives two static items from you. One is the tunnel token, which you get from the Claude Console. The other is a server certificate signed by a certificate authority (CA) that you register in the Console. Programmatic access is the recommended alternative.